Some project tag keys accept any value, and for such keys the Claude API's beta neither lists values nor adds them. The way to change that is in claude.ai's settings, where an owner can switch the key to a list. The API reports this situation with HTTP status 400 and the error code `tag_key_not_list`, whose `details` object is `BetaTagKeyNotListErrorDetails`.

```
error_code: "tag_key_not_list"
```